`/resume`, typed alone in the dispatch input of Claude Code agent view (the research-preview screen opened with `claude agents`), opens a picker of past sessions. The dispatch input is the prompt field at the bottom of the screen. The picker covers the repository that agent view was opened from, sorts newest first, and includes sessions you deleted from the list. Sessions that already have a row are left out. Press `Enter` on an entry to resume it as a background session, a conversation that runs with no terminal attached, and it rejoins the list as a row. `/continue` is an alias for the same command.